Khanh Aydin reviews scholarship applications for a foundation and suspects that the essay score her committee relies on tells them little about which students finish their degrees. She has several spreadsheets and is unsure which one is worth giving Claude.

For a signal-audit workbook, a spreadsheet Claude builds to check which screening criteria actually predict an outcome, the useful input is screening or pipeline data in CSV or XLSX form. In a hiring setting that means candidate records, interview scores, hiring decisions and outcomes. The same idea extends to any data where a signal is used to screen or sort a population, so Khanh's file of applicants, essay scores, award decisions and completion results fits. The data is optional: Claude can diagnose a misconception without it, and the file is needed only for the workbook.